The FreshBooks connector is a listing in the Claude marketplace, found at claude.com/marketplace/plugins/freshbooks. It lets a user put questions about their business finances to Claude in plain language. Answers are pulled directly from the user's FreshBooks account, so the listing presents it as a way to skip spreadsheets and log-ins. Its tagline reads: "Ask Claude how your business is really doing — straight from your FreshBooks financials".